An online grocery's infrastructure engineer has used up all the retries on a request for the repositories of a Claude Tag Bundle. Each attempt returned `503`.

When a repositories `503` from the Claude Tag API doesn't clear, retrying should stop and attention should turn to GitHub. One cause of this error is GitHub refusing Claude's requests, so the engineer checks that no GitHub organization in the Bundle blocks Claude's GitHub App, for example with an IP allowlist.

A second lasting cause applies if the request adds a repository: organizations that store data outside the US get a `503` on such requests, and the Anthropic account team can say whether that is the case. If neither explanation applies, the engineer contacts support. The API is a beta for Claude Enterprise organizations only, enabled with `anthropic-beta: experimental-claude-tag-2026-10-21`.